**Q: Our monitoring treats a 401 with `authentication_failed` as "login refresh failed", including the full-disk case. Is that still right?**

Not for the full-disk case. Version 0.3.301 of the TypeScript Claude Agent SDK changed the error reported when a full disk keeps the login from being refreshed. Two fields moved:

- `error` became `invalid_request`; it had been `authentication_failed`.
- `api_error_status` became `null`; it had been 401.

An alert that matches only `authentication_failed` or status 401 therefore misses a full-disk refresh failure from 0.3.301 on. Update that check to expect `invalid_request` with a `null` status. The change concerned only this situation, where the disk is full and the login can't be refreshed.